**How many tools can I mark `strict: true` in one request? Comparing Claude Opus 5.5 with Claude Opus 5.6.**

Claude Opus 5.6 allows 256 strict tools per request. Claude 5.5 and earlier models, Claude Opus 5.5 included, allow 20. The limits on optional parameters and union-type parameters are also gone on Claude Opus 5.6, so schemas with many of those no longer run into those two caps.

Only the complexity limits loosened. The other JSON Schema limitations for structured outputs and strict tool use still apply on Claude Opus 5.6. For example, every object must set `additionalProperties: false`, so add `strict: true` only to custom tools whose `input_schema` fits those limitations.